**Any way to see which terminal people run Claude Code in?**

Look at `terminal_type` in the Claude Code Usage Report, which you fetch from the beta endpoint `GET /v1/organizations/usage_report/claude_code`. It is a string on each record in the `data` array, and it names the type of terminal or environment where Claude Code was used:

```json
"terminal_type": "iTerm.app"
```

`"iTerm.app"` is one example value. Grouping the day's records by this field shows which environments your organization's usage came from. Whether usage was remote is a different question with its own field: the boolean `is_remote` is true for remote sessions, such as Claude Code on the web.